**What are all the federation-related inputs on the Claude Code Base Action, and what goes in each one?**

The Claude Code Base Action (`anthropics/claude-code-base-action`) has five inputs for Workload Identity Federation, the method in which the workflow's GitHub OIDC token is exchanged for a short-lived access token:

- `anthropic_federation_rule_id` holds the federation rule ID, which starts with `fdrl_`. It requires the `id-token: write` permission.
- `anthropic_organization_id` holds the Anthropic organization UUID.
- `anthropic_service_account_id` holds the ID, starting with `svac_`, of the service account that the federated token acts as.
- `anthropic_workspace_id` holds the workspace ID, which starts with `wrkspc_`.
- `anthropic_oidc_audience` sets the audience for the GitHub OIDC token request.

All five default to an empty string (`''`).